**Q: Sideloaded the Claude manifest, closed the Excel window, opened it again. Nothing there. What did I miss?**

Excel was probably still running in the background. After a sideload, the debug command in Anthropic's claude-for-msft-365-install plugin says to fully quit and reopen Excel, Word or PowerPoint, because a backgrounded app won't re-read the registry or rescan the folder. Check Task Manager first on Windows. On macOS, run this first:

```bash
pkill -f "Microsoft Excel"
```

After the relaunch, the Claude Office add-in appears under Insert → My Add-ins, where you can pin it. Windows also shows it on the Home tab / Shared Folder group.